**Q: I'm trying to work out where my money goes each month, and I also keep some investments and crypto in OnePay. If I hook OnePay up to Claude, how detailed can I get?**

You can get down to the transactions themselves. The OnePay integration in the Claude marketplace lets you drill into transactions in three ways, by date, by merchant, or by category, to understand your spending. You might ask Claude about what you spent at one merchant, or about a single category over a range of dates. For the investing side, the integration lets you monitor your investment portfolio and crypto holdings alongside your cash.